**What's in the identity token that Claude Tag presents to AWS? I assumed the audience would be unique to my org.**

The audience isn't unique: it is `sts.amazonaws.com` for every organization, so it can't identify yours. The three values to know are:

- **Issuer:** `https://identity.anthropic.com/agents`, which is also the URL of the identity provider you create in AWS, `/agents` path included.
- **Audience:** `sts.amazonaws.com`.
- **Subject prefix:** `wimse://identity.anthropic.com/org/<your organization ID>/agent/`.

Every token's subject starts with that prefix and ends with the ID of one agent, meaning Claude's identity in one Slack channel. The subject is what carries your organization ID, so the IAM role's trust policy must require at least this prefix.